**Perimeter rules added, request still failing**

*Q: I saved my VPC Service Controls rules for our Claude Tag Google Cloud identity connection five minutes ago, and Claude's request is still refused. Did I get the rules wrong?*

It may be too early to tell. A change to a VPC Service Controls perimeter can take up to 30 minutes to take effect, so a refusal after five minutes doesn't show that the rules are wrong. Once that time has passed, confirm the rules by asking Claude to run the request that failed. Do this in a Slack channel where the connection applies, because federated connections work only in agent sessions and won't work from a direct message with `@Claude`.